**Q: What counts as "delegating" in Claude Cowork?**

Anthropic's July 16, 2026 guide to Claude Fable 5 in Claude Cowork defines delegating as handing Claude a decision you would normally make yourself. It names three ways to do that:

- **Delegate the approach:** provide the material, describe the outcome you want, and let Claude Fable 5 choose how to get there.
- **Delegate the procedure:** let Claude Fable 5 pick which skills (procedures your team has taught Claude) to use and when.
- **Delegate the timing:** describe the outcome of work you want repeated, and Claude sets up the schedule as a recurring task.